**When an agent runs out of turns or budget**

A Claude Agent SDK run that exhausts its turn limit or spending limit does not have to restart from nothing. Save the `session_id` from the error result, catch the exception that a single-shot `query()` raises right after that result (`try`/`except` in Python, `try`/`catch` in TypeScript), then pass the ID to `resume` along with a larger limit. The two outcomes that this recovery applies to are `error_max_turns` for turns and `error_max_budget_usd` for budget.

```python
options = ClaudeAgentOptions(
    resume=session_id,
    max_turns=20,  # higher than the limit of the run that stopped
)
```